Owen keeps shared configuration on the servers where his team's Claude Code cloud sessions run. He wants to know where the copy that sessions start from is stored, and whether he gets a say in it.

In a self-hosted environment (public beta on Team and Enterprise plans), the runner process takes a snapshot of the host config directory at startup and seeds each session from it. `--host-config-snapshot <mode>` chooses where that snapshot lives. `disk`, the default, keeps it in a runner-owned directory under `--base-dir`. `memory` holds it on the heap, capped at 64 MiB.

```bash
claude self-hosted-runner \
  --environment-secret-file /etc/runner/secret \
  --host-config-snapshot memory
```

The variable form is `SELF_HOSTED_RUNNER_HOST_CONFIG_SNAPSHOT=memory`, and the flag overrides it when both are set. The option requires Claude Code v2.1.271 or later.